**Our support team retypes "answer in bullet points and link the ticket" to Claude in Slack every morning. Can that be made permanent?**

Yes, with the Claude Tag `instructions` setting, which holds standing guidance that Claude reads in every session. Through the Claude Tag API (beta, Claude Enterprise organizations only), the update looks like this:

```json
{"settings": {"instructions": "Answer in bullet points and link the ticket."}}
```

The text can be at most 8,192 characters, counted after leading and trailing white space is trimmed. In C# and Go the name is `Instructions`, and in claude.ai the field is **Channel instructions**. Watch the label: a field called just **Instructions** in claude.ai holds a Bundle's instructions, which are separate and aren't among the six Claude Tag settings.